Seven required charts in Anthropic's initiating-coverage skill describe the company and its market. Five run in sequence: Company Overview/Timeline (chart_05), Key Milestones Timeline (chart_06), Organizational Structure (chart_07), Product Portfolio Overview (chart_08) and Customer Segmentation (chart_09). The other two are Market Size Evolution (TAM) as chart_15 and Competitive Positioning Matrix as chart_16. Task 4 of this equity-research plugin skill in anthropics/financial-services files all seven under "Company 101".